An outcome in Claude Managed Agents (beta), a task scored against a rubric, can stop being graded because its iteration limit has been hit. The grader runs no more cycles from then on, although the agent may make one last revision before the session turns `idle`. Any such revision is therefore not scored. Clients recognize this case when `span.outcome_evaluation_end` carries the `result` value `max_iterations_reached`.